The books at a catering company are closed for the month, and the fresh cash forecast shows that wages could be tight. The owner wonders what she can do next with numbers that have just been reconciled.

The close-month skill in Anthropic's Small Business plugin names three follow-ups that Claude can offer after a run. If the forecast flagged a payroll risk, "can I make payroll" runs `/plan-payroll`. "Who owes me money?" runs `invoice-chase` on the accounts receivable (AR, the money customers owe) that the close just confirmed. "The weekly pack, on schedule" runs `/report-pack` so these numbers recur. The payroll offer is conditional on the forecast, and the caterer's forecast meets that condition. Claude offers the most relevant step first, makes three offers at most, and does not repeat one she declined in the same session.